Six mileage lookups can be requested in a single afternoon's run of a car-rental fleet review, all through the same function. The developer wonders how each reply finds the right request when the function name is identical every time. Claude Managed Agents (beta) links them by ID. Each request is an `agent.custom_tool_use` event, a call to a custom tool that the client runs itself. The reply is a `user.custom_tool_result` whose `custom_tool_use_id` is that event's `id`, and the output travels as a text block in `content`. In TypeScript, for a call whose `evaluated_permission` is `"allow"`:

```typescript
const result = await callTool(event.name, event.input); // your function; returns text
await client.beta.sessions.events.send(session.id, {
  events: [{
    type: "user.custom_tool_result",
    custom_tool_use_id: event.id,
    content: [{ type: "text", text: result }],
  }],
});
```